The prompt caching discount on the Claude API has three limits. It starts with the second request, because the first is billed at full cost. It covers only the cached portion, so input outside the cache gets no reduction. Its size is on the order of 90% but varies, since the price of a cache read (reusing content that is already cached) differs by model. A budget should therefore use the cache read price of the specific model, treating "about 90% cheaper" as a rough guide.